Claude Platform (API) still offers Claude Sonnet 4.6. The December 2026 change removed Sonnet 4.6 from the model selector in Claude (Free, Pro, Max, and Ultra plans, December 8) and from the model list in Claude Code (Pro, Max, and Ultra plans, December 17), but it didn't affect the API. Team and Enterprise plans are the other place where Sonnet 4.6 remained available.